**Questions about deleting an Enterprise Frontier Safeguards customer's user profile**

These answers are for platforms that serve Enterprise Frontier Safeguards (EFS) customers through the Claude API.

**Why was my delete request refused?**
Either a workspace linked to the user profile hasn't been archived, or a bucket was attached and the 3-hour wait after archiving isn't over. The API refuses in both cases.

**Can I restore a workspace if I archive it by mistake?**
No. Archiving is permanent. It detaches the workspace's bucket and stops requests, though the stop isn't always immediate.

**Does archiving erase the workspace's data?**
It doesn't. Files and message batch results remain, and they can be neither downloaded nor deleted afterward. Save what you need and delete what you must erase while the workspace is active.

**What is the full sequence?**
Stop requests and close Safety Cases, save or delete files and results, archive every linked workspace, wait 3 hours if there was a bucket, and send the delete request last.

**May I delete and recreate a profile for a current customer?**
A customer whom you still serve should keep the same profile. A necessary replacement must stay inside the limit on changes. The eligibility mark disappears with the deleted profile, so a customer keeping zero data retention (ZDR) needs to be on a new, approved user profile beforehand.

**Can the customer revoke bucket access once the profile is gone?**
Have them retain the bucket, any key, and Anthropic's access to each. Speak with your Anthropic account team before they withdraw that access.